**My code expects an error when it fetches a redacted memory version from the Claude API, but the call goes through. Is that a bug?**

The API is behaving as designed. In the Claude API's beta memory stores, retrieving a redacted memory version (one entry in a memory's history) succeeds. What changes is the returned `BetaManagedAgentsMemoryVersion` object, in which four fields are `null`:

```json
{
  "content": null,
  "path": null,
  "content_size_bytes": null,
  "content_sha256": null
}
```

This excerpt shows only the cleared fields. Rather than waiting for a failed request, make your code accept `null` for all four, including `path`. Use the `redacted_at` field to determine whether the version was redacted.